**Q: I assume `/claim-chart` charts every claim in the patent once I give it the number. Is that how it works?**

Not by default. In patent mode, the claude-for-legal `/claim-chart` skill asks for the patent number and the asserted claims, noting which are independent and which dependent, and it tells Claude not to chart unasserted claims unless the user asks. Intake also collects the priority date, which establishes the §102 bar and the effective filing date for the AIA (America Invents Act) or pre-AIA regime. The last item is existing constructions of the claim terms: a Markman order from the court, stipulated constructions, or constructions proposed in briefing.